Claude Managed Agents has an MCP connector whose configuration happens at two levels. At the agent level, the developer declares the MCP server. At the session level, credentials are injected, and those credentials are vault-based, meaning that they come from a vault, the Managed Agents piece that holds credentials. The server declaration and the credential injection are therefore separate steps tied to separate objects.